Two properties of an organization decide how much of the current Fable it can use. With zero data retention (ZDR), requests fail with `400 invalid_request_error`, because the model is a Covered Model that needs data kept for 30 days. In a CMEK (customer-managed encryption key) organization, the structured outputs feature is missing. Both are worth checking before adopting Claude Fable 5.2, model ID `claude-fable-5-2`.